**Telling apart two 400 responses when retrieving a skill**

An HTTP status of 400 does not by itself distinguish the two listed errors that a skill lookup in the Claude API can produce, because both use that status. The response body does: `error.details.error_code` holds either `organization_on_hold` or `claude_code_key_creator_not_member` for these cases. Beyond them, the general HTTP errors that any method can return remain possible. The two codes are the ones listed for the beta Get Skill endpoint, `GET /v1/skills/{skill_id}`.